**Q: I thought only MCP servers and gateways care about our agent identity keys. We've added workload authorization grants to self-hosted Claude Managed Agents. Does the list of parties to notify grow?**

It grows by two kinds of entries. A receiver is a party that must have your current public keys, and with workload authorization grants these count as receivers too:

- each authorization server
- the client registration for each `client_id` setting

This holds for a planned key change and for a leak. In a planned change, your servers shouldn't sign with the new key until every receiver has it, these included. Whenever you publish a key set, send it to the administrator of every authorization server.